**I think I found something unclear in the MCP spec, and I have an SDK question too. I assume both go to anthropics/claude-ai-mcp, since it has MCP in the name?**

Neither one belongs there. The anthropics/claude-ai-mcp repository deals with MCP (Model Context Protocol) integration in Claude.ai, and it lists both the specification and the SDKs among the things it does not cover. For the MCP specification itself, it points to the modelcontextprotocol/specification repository at https://github.com/modelcontextprotocol/specification. For MCP SDKs, it points to modelcontextprotocol on GitHub, at https://github.com/modelcontextprotocol. Take your spec question to the first address and your SDK question to the second.